Ingrid, a neuroscientist, has attached a data file to a Claude chat and is stuck on what to request. Every figure she can think of is one she has already made.

The Claude Academy course AI Fluency for Scientists (beta) suggests letting Claude propose the options. In the chat that holds the file, she sends:

```text
What could you show me from this data that I might not know you can make? Give me three ideas, including 3D, animated or interactive figures. For each one, say what I would see that I can't see now.
```

The prompt names 3D, animated and interactive figures explicitly, and it asks what each idea would reveal, which gives Ingrid a basis for choosing. She then picks the idea that interests her most and asks Claude to build it by its number.